# The `/claude-api latency-optimize` command in Claude Code

`/claude-api latency-optimize` is a Claude Code command that shipped in version 2.1.319 on November 6, 2026. It does two things for code that calls the Claude API: it finds where that code makes people wait, and it tries faster settings against your eval, meaning the evaluation you have for that code.

```
/claude-api latency-optimize
```